Marisol runs finance operations for a forty-person furniture importer. A colleague told her that their finance software appears among the connectors for Claude, and before she looked further she wanted to know what the product claims to cover, since her team handles supplier invoices, staff cards and the books.

The product is Light. Its listing in the Claude marketplace describes it as "the finance platform for your company's spend, bills, cards, and accounting." That description names four areas: spend, bills, cards and accounting. The listing carries the tagline "Work with your Light finance data in Claude" and offers an Add to Claude button. For Marisol, the four areas take in supplier invoices under bills, staff cards under cards, and the books under accounting.